An internal tools engineer tries to match Claude usage rows against her list of claude.ai user IDs, and none of the people line up. The rows come from `GET /v1/organizations/analytics/usage_report`, the Claude API's legacy report for Claude Enterprise organizations, which needs the `read:analytics` scope.

The mismatch comes from `claude_tag_user_id`. It belongs to Claude Tag, the Claude product in Slack, and holds a Slack user ID, not a claude.ai user ID. The identifiers in a response look like this:

- `organization_id`: `org_013FP9SaFPBg7Kw7fetjn6cF`
- `rbac_group_id` (a team): `rbac_group_012rppKaSVsmTo6NqRDXQXNF`
- `slack_channel_id`: `C0123ABCDEF`
- `claude_tag_user_id`: `U0123ABCDEF`

She should match that field against Slack user IDs. The three row-level fields are populated only when named in `group_by[]`, and `claude_tag_user_id` cannot be combined with `group_by[]=rbac_group_id`. New integrations should use `GET /v1/organizations/analytics/usage`.